To find out which Claude Design projects were deleted, look in the Claude Compliance API activity feed served by `GET /v1/compliance/activities`. A deletion is logged with the ID of the project that was removed, in the form "design_proj_01HX...". The object is called `DesignProjectDeleted`, and its type and project fields look like this:

```json
{
  "type": "design_project_deleted",
  "design_project_id": "design_proj_01HX..."
}
```